**Q: A colleague told me that Claude Code can lay out a pull request review on a Miro board and link to it from the PR. Did I hear that right?**

You did. The Miro plugin for Claude Code includes a skill called `/miro-code-review`, which turns any pull request (PR) into a visual code review on a Miro board. The review on the board includes a file-changes table, architecture diagrams and summary docs. It is linked back from the PR, so someone looking at the pull request can get to the board. This skill is one of two that the plugin offers for development workflows, the other being `/miro-code-spec`, which extracts board content into local spec files.